An IT administrator, Gareth, has rolled out Claude Code v2.1.323 to a company on the Team plan. One engineer says that Claude draws charts on her home laptop with that same version, yet nobody at work has the ability.

The version floor explains the difference. Chart drawing comes from `cc-plugin-easel`, the charts mod built into Claude Code, and its minimum version depends on the plan. It needs Claude Code v2.1.321 or later in general, but Team and Enterprise require v2.1.326 or later. Version 2.1.323 clears the first number and misses the second.

Gareth should move the team to v2.1.326 or later, then run `/plugin` and search for `cc-plugin-easel`. He uses the **Installed** tab before v2.1.333 and the **Built-in** tab from then on. The mod also requires sign-in with a claude.ai subscription, and macOS or Linux outside WSL.